Only one code challenge method, `S256`, works with signing in with Claude, a beta feature, and it appears under `code_challenge_methods_supported` in the discovery document. The choices elsewhere are similarly narrow. The sole response type is `code` (`response_types_supported`), and the sole response mode is `query` (`response_modes_supported`). Tokens are obtained with the `authorization_code` or `refresh_token` grant (`grant_types_supported`). The document also reports `true` for `authorization_response_iss_parameter_supported`.